A support manager's ticket counts skip some calendar days, jump around from day to day, and span very different magnitudes across queues. The graphing skill in the claude-tag-data-viz plugin (anthropics/claude-tag-plugins) includes three small chartkit data helpers, and says to use them only when they fit. `zero_fill_days(pairs)` fills missing days with zero, since gaps mislead on a continuous axis; it should be skipped when the gaps come from sparse sampling rather than an absence of events. `rolling_mean(values, w)` computes a trailing average in which early points average what exists so far. `log_floor(values)` gives a lower bound one decade down for log scales, where a bar equal to the axis minimum would otherwise have zero height.